**Installing the Anthropic Java SDK for OpenTelemetry**

`com.anthropic:anthropic-java` is the Anthropic Java SDK. To set up OpenTelemetry tracing, add it to your dependencies, or update an existing declaration to at least version 3.27.0. In Gradle:

```kotlin
implementation("com.anthropic:anthropic-java:3.27.0")
```

Maven uses groupId `com.anthropic` and artifactId `anthropic-java`. If the application doesn't use the OpenTelemetry SDK yet, also add `io.opentelemetry:opentelemetry-sdk` and `io.opentelemetry:opentelemetry-exporter-logging`, both at the latest version on Maven Central. They provide the OpenTelemetry SDK with a console exporter that prints spans.